Leila, an analytics manager, reports that one of her company's connected tools is used almost entirely for lookups. A colleague points out that her read and write figures together look far too small for such a popular tool.

She has skipped the third bucket. In the beta Get Connector Usage endpoint (`GET /v1/organizations/analytics/connectors`, Claude Enterprise plan, `read:analytics` scope), `unclassified_call_count` holds tool calls with no trusted read-only annotation. Such calls are common for two reasons: the annotation is optional in the MCP spec, and it is discarded when connector access controls are active. The field shows how much of the day's classified activity the read/write split really covers. In Python, for one non-null `row` of the `data` array with at least one call:

```python
split = row["read_call_count"] + row["write_call_count"]
coverage = split / (split + row["unclassified_call_count"])
```

Leila publishes that coverage figure next to her read-to-write ratio.